Reopening a local Code session after Claude Desktop crashed in the middle of Claude's work makes Claude pick that work up again in third-party (3P) deployments. The interrupted step may run a second time, and Claude calls the model provider with no prior question to the user. The feature is called crash recovery, and it arrived on 2026-12-22 in v19.56994.1.